**On a marketplace, I assume I can tag each seller's text separately and let our trusted top sellers skip the fencing in the commerce-agents setup?**

That isn't how the reference design works. The marketplace rules in the commerce-merchant-operations skill, from Anthropic's anthropics/commerce-agents repository, send the content of many sellers through the one fence. The fence is the wrapper that tool results come back inside; for the merchant agent it is `MERCHANT_FENCE` in `merchant_agent/fencing.py`. The rules give no per-seller label, and they allow no seller whose text escapes the fence. A top seller's listing text is fenced in the same way as that of any other seller on the marketplace.